`response.usage` is the usage data on a Claude API response, and logging it counts as a cost-optimization step in its own right. For an application that records no usage today, adding that logging is a free win, meaning a change that does not lower output quality. It also becomes the channel through which every later cost lever is measured when the usage and cost reports are not available.